**Not all feedback on an agent is good feedback. My understanding is that Warp's webinar on Claude agents deals with which corrections to skip. True?**

True. The on-demand webinar "How Warp builds self improving agents on Claude" presents Warp's approach to evaluating feedback signals and deciding what the agent should learn versus ignore. The topic is listed as "Frameworks you can steal", so the approach is offered for other teams to reuse. It sits within the session's wider subject of self-improvement loops, in which human feedback signals are captured and turned into updates to an agent's skills.